`workspace:manage_tunnels` is the OAuth scope given to federation rules made through the MCP tunnels create-tunnel modal. It illustrates an exception in Workload Identity Federation for the Claude API. A federation rule, which binds an identity provider to a service account, normally defaults to the scope `workspace:developer`. Some products, however, lock the scope when you create the rule from their flow, so the scope on those rules is set by the product rather than chosen by you.